An eval result in which a tool seems to have no effect allows two readings: the model fell short, or the tool never reached the agent. When hill-climbing a Claude-powered app with `/claude-api hillclimb`, the second possibility gets ruled out before anyone says "the model can't do this." For a tool that the score depends on, the wiring check is short, and it consists of seeing the tool show up in the agent's tool list.